**How much margin and spacing does Anthropic's pptx skill want on a slide?**

The pptx skill in Anthropic's anthropics/skills GitHub repository, a set of instructions Claude loads when it works with PowerPoint files, sets slide margins at a minimum of 0.5" and puts 0.3-0.5" between content blocks. It also tells Claude to leave breathing room and not to fill every inch of the slide.

Within that range, the skill wants one choice applied throughout. Its list of common mistakes includes mixing spacing randomly, and the fix it gives is to choose either 0.3" or 0.5" gaps and use them consistently.